**If I write a `"listing"` tool for the Managed Agents MCP server quickstart, am I right that filtering the results is my job?**

That's correct. Tools in the MCP server (TypeScript) × Claude Managed Agents quickstart, from anthropics/claude-quickstarts, are registered with a scope of `"agent"`, `"session"` or `"listing"`, and the scope is what runs the `ALLOWED_AGENT_IDS` check. A tool with the `"listing"` scope takes no ID, so it has to filter its own results. The project's CLAUDE.md points to `listAgents` as the pattern to follow: a new listing tool should filter what it returns the way `listAgents` does.